# Comparing Three Connector Errors That Share HTTP 400

Every error that the beta Connectors API on the Claude Platform defines uses HTTP status 400, so the status does not tell them apart. The `error_code` does. There are four codes, and each has a details object that repeats the same code: `connector_previously_removed` pairs with `BetaConnectorPreviouslyRemovedErrorDetails`, `connector_requires_setup` with `BetaConnectorRequiresSetupErrorDetails`, `connector_unavailable` with `BetaConnectorUnavailableErrorDetails`, and `too_many_connectors` with `BetaTooManyConnectorsErrorDetails`.

Three of the four are compared below, because their causes and remedies differ sharply.

| Code | Cause | What remains possible |
|---|---|---|
| `connector_previously_removed` | The organization enabled the connector earlier and later removed it. | Only an owner in claude.ai can enable it again, which approves the Connector Request. |
| `connector_unavailable` | The connector cannot be enabled for the organization, for example because the connector directory no longer lists it or does not offer it to the organization. | Neither the API nor claude.ai can enable it. Deny the Connector Request so that waiting members are answered. |
| `too_many_connectors` | The organization has more connectors than the endpoint can list or, with the `enabled` filter, more connector tool restrictions than it can filter by. | Retrying will not help. The message says whether listing without `enabled` will. |

The first two rows concern enabling a connector and the fate of a Connector Request, the request that members wait on until it is approved or denied. They differ in whether claude.ai offers a way forward: it does for a removed connector and does not for an unavailable one. The third row concerns listing and is about volume.